**Why an author's later edits don't reach colleagues**

Suppose a member of a Claude Team or Enterprise organization submits a skill for review and then rewrites part of it the next day. The rewrite changes only that author's personal copy, and the reviewer continues to see what was originally sent. For the organization to receive the rewrite, it has to be submitted as a new version and win approval. Plugins work the same way, because review always covers a fixed version.